Seeing your app's name on the page where Claude asks the user to approve a sign-in is half of the evidence that a Sign in with Claude integration (beta) is set up correctly. The other half isn't visible on that page: it's in the token response. Sign in with an account on the OAuth app's **Test users** list, which already includes the app's creator, and inspect that response for the field named `id_token`.